**Tunnel tokens, TLS private keys and breach reports**

Tunnel tokens and TLS private keys are secrets that your organization, not Anthropic, secures when it runs MCP tunnels on Claude Platform (research preview). Treat each as high-value. The danger is the pair: an attacker with the tunnel token and just one TLS private key could impersonate your proxy, the component that routes requests to your Model Context Protocol (MCP) servers, and read request payloads. If you suspect a breach, notifying Anthropic is your responsibility as well.